**Briefing: Anthropic's two re:Invent announcements for building with Claude on AWS**

At AWS re:Invent, Anthropic announced two additions to the ways customers can build with Claude on AWS: Claude Managed Agents for Amazon Bedrock and Claude via AWS AI Factories. The stated aim was more customer choice on two questions, namely how agents are built and where Claude is deployed.

*How agents are built.* Claude Managed Agents for Amazon Bedrock was announced in public preview. Teams can use it to build and run agents able to work for hours at a time. AWS operates the service and processes the data.

*Where Claude is deployed.* Claude via AWS AI Factories places Claude models inside a customer's own data center, on infrastructure that AWS deploys and operates. Anthropic said this was the first time that it and AWS were bringing Claude models on premises. The intended customers are organizations that regulation and sovereignty rules oblige to keep their most sensitive data in their own data centers, where Claude had not previously been available.

*Models.* Anthropic announced that AI Factories customers will have access to Claude Opus, Claude Sonnet and Claude Haiku models. Claude Fable is treated differently: access to it will vary by geography.

*Safeguards status.* The announcement also covered Enterprise Frontier Safeguards (EFS), in which automated safety monitoring analyzes data stored directly on infrastructure that the customer controls. At that time EFS was in public beta for eligible customers. Its relationship to the two new offerings differed: Anthropic said EFS will also be available in AWS AI Factories, but that it did not currently cover Claude Managed Agents sessions.